**How the ACME Tickets shows stay in the future**

Show dates in the fixture data of the anthropics/commerce-agents entertainment demo are written relative to `dates_anchored_to` in `catalog.json`, yet they keep ahead of the clock. Each time the demo boots, the dates advance in whole-week steps, and the same shift reaches the pacing book and any order line naming a show. The code responsible is `shift_event_dates` in `api/mock_ticketing.py`.